**Whether Ask Data can alter a Rystad account**

If we connect Claude to Rystad through the Ask Data plugin, could it end up modifying something in our Rystad account?

It can't. The Rystad Energy - Ask Data connector in the Claude marketplace is read-only. Its listing states that it "runs queries against your subscribed data and never changes anything in your Rystad account." Its work consists of locating the data cubes (Rystad's proprietary datasets, such as UCube and PowerCube) in your subscription that can answer a question, querying them and returning figures to Claude. The data it reads is the data your subscription covers, and the account stays as it was after each query.